**Look for a hard-coded 1,568**

Before moving an image pipeline from Claude Opus 4.6, 4.5 or 4.1 to Claude Opus 5.6, search it for the number 1,568. On those older models it is both the long-edge pixel limit and the visual token limit. Any step that rescales points or bounding boxes with it can return incorrect coordinates on the new model. Replace it with 2,576 for the long edge and 4,784 for visual tokens, the limits of Claude Opus 5.6's automatic high-resolution image support.